Between the Workload Identity Federation environment variables and the active profile, the `ant` CLI checks one more credential source. It yields to a complete set of federation variables but takes priority over the active profile, and it authenticates with Google Application Default Credentials. The CLI does not wait for a full configuration: a project, a workspace ID or a location on its own brings it into use. This source is the group of settings for Claude Models on Google Cloud (Anthropic managed), supplied through `--google-cloud-*` flags or `ANTHROPIC_GOOGLE_CLOUD_*` variables.